While building an example that draws charts, an economist at a research institute finds she needs a library the project doesn't have yet. She opens the project's configuration file, ready to type the library's name into the list by hand. In Claude Cookbooks (anthropics/claude-cookbooks), that is the step to avoid: the repository's CLAUDE.md says never to edit pyproject.toml directly.

Dependencies are added with uv commands instead. There are two forms:

```bash
uv add <package>
uv add --dev <package>
```

She replaces `<package>` with the name of the library. The plain form adds a dependency, and the form with `--dev` adds a development dependency. The same tool handles the initial setup of the repository, where `uv sync --all-extras` installs the dependencies. For her charting library, she closes pyproject.toml unchanged and runs `uv add` with the package name.